# Code review: `params` for a Claude API beta Message Batch request

The excerpt below comes from one request bound for `POST /v1/messages/batches` (beta). The `model` and `messages` fields are omitted from the excerpt.

```json
{
  "max_tokens": 2000,
  "thinking": {"type": "enabled", "budget_tokens": 512},
  "speed": "fast",
  "stop_sequences": "END",
  "tools": [
    {
      "name": "get_stock_price",
      "input_schema": {
        "type": "object",
        "properties": {"ticker": {"type": "string"}}
      }
    }
  ]
}
```

**`thinking`: change required.** Manual extended thinking, selected by `{"type": "enabled"}`, needs a `budget_tokens` of at least 1,024, and 512 is below that. Thinking tokens also count toward `max_tokens`, so revisit the 2000. The alternative `{"type": "adaptive"}` lets Claude decide when and how much to think. Confirm which `type` values the target model accepts, since that depends on the model, as does the result of leaving `thinking` out.

**`stop_sequences`: change required.** The field is an array of strings, so write `["END"]`. Code that reads the result should expect `stop_reason` `"stop_sequence"` with the matched text in `stop_sequence`, or `"end_turn"` when the turn completes naturally.

**`speed`: verify.** `"fast"` is valid, as is `"standard"`, and it enables high output-tokens-per-second inference. Some models require the `fast-mode-2026-02-01` beta header for it.

**`tools`: suggestion.** The definition has `name` and `input_schema`, the JSON schema for the `input` that the model emits in `tool_use` blocks. It lacks a `description`, which is optional but strongly recommended.

**Planned additions.** The author intends to attach MCP servers and control the output format. `mcp_servers` holds at most 20 entries. Output options such as the format belong in `output_config`, and information about the request itself goes in the `metadata` object.